The Government Entities provision for Specialized Access in Anthropic's Cyber Verification Program has a narrow reach. A FISMA Authority to Operate with an annual independent Inspector General assessment against NIST SP 800-53, or an equivalent national scheme, satisfies just Managed Devices and Malware Protection, Background Checks, and Incident Procedure. The qualifying entity must still meet every other requirement, including Multi-Factor Authentication, Credential Management, Single Sign-On and Organization Accounts, Approved Users, Gateways, Customer-Operated Credential Systems, Revocation, Offboarding, and Network Egress.